`stop_reason: "model_context_window_exceeded"` tells a Claude Messages API caller that the response filled the model's context window. The output should be treated as truncated. It differs from `max_tokens`, which refers to the limit set in the request; here the boundary is the context window of the model. For a request that enables Resumable Messages (beta), follow the Resumable Messages procedure for this value instead of the standard handling.